Does a crowded tool list make Claude pick the wrong tool? In Anthropic's measurement on an earlier Claude model, with as many as 502 tools available to an issue-triage agent, it never did, and accuracy fell in the same range whether or not the unused definitions were present in the request. What those definitions did affect was the bill. At that scale, the reason to use tool search with `defer_loading`, which loads a definition only when needed, is to spend less rather than to repair tool selection.